**Q: Is setting `HTTPS_PROXY` once, on the tunnel client, enough for a Claude Enterprise MCP tunnel installed by Helm?**

One place isn't enough, because the setup component needs the forward proxy's address as well. Put it in both:

```yaml
setup:
  extraEnv:
    - {name: HTTPS_PROXY, value: "http://proxy.example.corp:3128"}
tunnel:
  client:
    extraEnv:
      - {name: HTTPS_PROXY, value: "http://proxy.example.corp:3128"}
```

Merge these lines into `values.yaml` under keys that are already there, such as `tunnel`, instead of repeating a key. The address ends up stored in the pod spec and in the Helm history, so it should contain no credentials. When the forward proxy requires them, the preferred fix is a rule on it that lets the stack through without credentials.